Between 20 and 30 distinct issues in Wiz's new Go PDF library were resolved without Claude ever seeing customer data, according to Anthropic's customer story about the cloud security company. The data had to remain on-premises, so engineer Liron Levin worked in a loop of five to ten iterations per file. Claude Code wrote a diagnostic tool limited to structural, non-sensitive details, the tool ran in a secure sandbox, and its redacted output went back to Claude. Levin's team calls the method "polymorphic zero-knowledge debugging."